# Questions about telemetry and request logs for Claude Code under the Enterprise Admin Console

**Is OpenTelemetry export a complete record of Claude Code use in the terminal?**

No. A developer can stop the export on their own computer, and a very short export timeout is one way to do it. They can also alter the identity that the export sends.

**Can data end up at a different organization's collector?**

It can on a computer with no managed settings. If the developer signs in to another organization that manages Claude Code from the Enterprise Admin Console in the same way, that organization's settings replace yours, and its OpenTelemetry collector is one of them. Putting `forceLoginOrgUUID` or `allowedAdminConsoleOrgUUIDs` in the computer's managed settings limits this.

**Do the settings that Claude Code applies always come from Anthropic?**

Not necessarily. A developer can route Claude Code's traffic through a proxy and certificate authority of their own. That proxy can respond in Anthropic's place, so Claude Code can accept settings that Anthropic didn't send. Only controls outside Claude Code limit this.

**What should we use to log every model request, or to cap spending and request rates?**

Use an LLM gateway. It is the way to enforce budgets and rate limits and to log each model request. In the console, the **Inference provider** field on the **Connection** page under **Organization settings > Desktop 3P** sends Claude Code's model requests to a provider or gateway, unless the provider is Claude Platform on AWS or Claude Models on Google Cloud (Anthropic managed).